Constraints create new behaviors in models, according to Philip Martin, Uber's CISO (Chief Information Security Officer), and so Uber's security work runs as a cycle. Data on model behavior trends is examined, in many cases with LLM assistance; behaviors the team did not know were possible are detected; safeguards against them go into the real-time platform; and the behaviors that emerge next are found in turn. In Anthropic's October 13, 2026 interview, Martin listed this as defenders' number two priority for securing AI systems: better understanding emerging patterns.